**Why channel-level configuration is ignored in a shared Slack channel**

An admin may add instructions, memory, access, or a bundle to a channel or workspace and find that Claude Tag doesn't use them. This is expected when the channel is shared across multiple Slack workspaces that all belong to one Claude organization. Claude still works in such a channel, but workspace-level and channel-level additions are left out. What it does use is the access and settings on the **Slack** page, the page whose configuration reaches every workspace.